**Q: My sense is that a $100K cap in a SaaS deal can mean very little once the big indemnities are carved out. Does the claude-for-legal vendor review see it the same way?**

Yes. Anthropic's claude-for-legal vendor-agreement-review skill says that a $100K liability cap with uncapped indemnity for data breach, IP and confidentiality "is functionally uncapped for the claims that actually arise in SaaS disputes." To expose this cap-carveout interaction, it has Claude enumerate what sits above the cap (the carveouts) and what sits below it (the liability that is actually capped). Claude then assesses whether that remaining portion, which the skill calls the capped surface, is meaningful or nominal for the particular vendor's risk profile.